`~/.claude/channels/imessage/access.json` is the file in which the Claude Code iMessage channel plugin stores all of its access state. The `/imessage:access` skill commands edit this file. The plugin's server reads it again each time a message comes in, so an edit takes effect without a restart. One setting changes that behavior by pinning the configuration to whatever was on disk when the server booted:

```
IMESSAGE_ACCESS_MODE=static
```